**Letting the tunnel stack create its own CA and server certificate**

If you want a Claude Enterprise MCP tunnel's Docker Compose stack to produce both the certificate authority (CA) and the proxy's server certificate for you, it can place them in `data/`, leaving any CA found in that directory in use. The component that does this is the `setup` service, and it needs an Owner's setup token for the beta tunnel certificate API. Read the token into the variable `API_TOKEN` with `read -rs API_TOKEN`, run `export API_TOKEN`, and then start the service from the deployment directory:

```bash
docker compose run --rm -T -e API_TOKEN setup </dev/null
```